A freelance DevOps contractor, Tomasz, is asked by a publishing client to register the client's own cloud bucket with Anthropic through Terraform. His first apply comes back with a 404, and he wonders whether he mistyped something.

There are two prerequisites for the `anthropic_beta_external_storage` resource in the Anthropic Terraform provider, which is in public beta. The resource describes External Storage, a bucket in the organization's own cloud account that Anthropic writes inference data to. First, it needs an organization-level credential. Second, Anthropic must have enabled External Storage for the organization, and the API returns a 404 when it has not. Tomasz should therefore confirm two things with the client before he rewrites any configuration: that the credential he was given is an organization-level one, and that Anthropic has enabled External Storage for that organization.